**How can I tell whether my encryption key or storage bucket is actually in effect for a given region on a Google-managed project?**

Look at the per-region status. In the Claude API's beta Data Controls API for Google-managed projects, both controls report one. The customer-managed encryption key (CMEK) control uses `BetaGoogleManagedProjectCMEKRegionStatus`, and the customer-owned storage control uses `BetaGoogleManagedProjectStorageRegionStatus`. Each type has five variants, and these include not configured, pending and active. For CMEK those three are `BetaGoogleManagedProjectCMEKRegionNotConfigured`, `BetaGoogleManagedProjectCMEKRegionPending` and `BetaGoogleManagedProjectCMEKRegionActive`. For storage they are `BetaGoogleManagedProjectStorageRegionNotConfigured`, `BetaGoogleManagedProjectStorageRegionPending` and `BetaGoogleManagedProjectStorageRegionActive`. Code that handles these statuses should expect two further variants for each control.